**Q: My estimate for our agent project has line items for a loop, a tool runner, a sandbox and a runtime. Which ones go away if we adopt Claude Managed Agents?**

All four. Claude Managed Agents (beta) is aimed at workloads that need minimal infrastructure, and it removes the work of building your own agent loop, tool execution layer, sandbox and runtime. Anthropic provides the harness, and an Anthropic-managed cloud sandbox can serve as the place where sessions run.

What stays in the estimate is configuration and application code. You define an agent (model, system prompt, tools, MCP servers, skills), create an environment that says where it runs, start sessions, send user messages as events and read the streamed responses. A team that prefers to own the loop would use the Messages API.